**Q: What should I be able to do after Lesson 5 of AI Fluency for Students?**

Lesson 5 of Claude Academy's AI Fluency for Students, titled "Being the human in the loop," sets four learning goals. By the end, you should be able to:

1. Understand what it means to be "the human in the loop" in AI interactions, meaning the person who keeps decision-making control.
2. Create a personal AI collaboration policy that reflects your values.
3. Develop guidelines for responsible AI use in your academic and professional life.
4. Build a framework for continued growth in AI Fluency.

The third goal covers professional life as well as academic life, so the guidelines you develop are meant for work as well as for coursework.